**Beyond "you may run without asking," does the Workflow tool description teach anything about doing multiagent work well?**

Yes, it covers two more things. In Anthropic's orchestration mode example for the Claude API, Workflow is the tool that fans tasks out to parallel subagents, and its description includes granularity guidance for sizing that fan-out: scope each subtask to a distinct concern, component or question. It also names quality patterns that the model can reach for:

- A verification wave, in which a second set of agents checks the first set's findings.
- A completeness critic, one agent that hunts for what the others missed.
- Multiphase sequencing, which runs understand, design, implement and review as separate workflow calls and reads results between phases.

These sit alongside the opt-in rule and standing consent.